**A plugin we uploaded this morning already shows `organization_installation_preference: "available"`, and nobody on my team set that. Where did it come from?**

It most likely came from the marketplace. In the Plugins API for Claude Enterprise organizations, a plugin with no organization-wide installation setting of its own reports its marketplace's `default_installation_preference` in that field. The rule also covers plugins added after the default was chosen, so a new upload picks it up.

The default is written with `POST /v1/organizations/plugin_marketplaces/{marketplace_id}`, which requires the `write:plugins` scope and returns the marketplace. The call works on organization-owned marketplaces, whether their source is `manual` or they are synchronized from a repository. A member's personal marketplace rejects it with `403`.